"What happens when you talk to AI?" is a video in Claude Academy's AI Fluency collection that walks through what goes on under the hood when an AI appears to be "thinking". The same collection includes "Can you trust what AI tells you?", which asks whether a confident, well-organized, perhaps even cited answer can be trusted. A third piece, "What does AI know about me?", looks at what an AI actually knows once a person gives it details such as medical questions or money worries.